**How many blocks can I mark if the top-level field is also on?**

*I've assumed the automatic breakpoint is a freebie on top of my usual four.*

It isn't extra. A Claude request has 4 cache breakpoint slots, and automatic caching (the top-level `cache_control` field) occupies one of them. The two approaches are compatible, so you can mix them, but that leaves room for 3 explicit breakpoints, which are `cache_control` markers on individual content blocks.

Send 4 explicit block-level breakpoints together with the top-level field and the API returns a 400 error, since no slot remains for the automatic one. Either remove one block marker or drop the top-level field. Mixing isn't possible on Amazon Bedrock (`bedrock-runtime`), which rejects the top-level field.